# Choosing a class by medium in the Zoom Video SDK for Windows

Audio, video and screen sharing each have classes in several families of the Zoom Video SDK for Windows. This guide arranges the class list from the partner-built Zoom plugin's API reference (anthropics/knowledge-work-plugins) by medium and by task.

| Task | Audio | Video | Share |
|---|---|---|---|
| Control the feature | `IZoomVideoSDKAudioHelper` | `IZoomVideoSDKVideoHelper` | `IZoomVideoSDKShareHelper` |
| Work with settings | `IZoomVideoSDKAudioSettingHelper` | `IZoomVideoSDKVideoSettingHelper` | `IZoomVideoSDKShareSettingHelper` |
| Inject media (virtual device) | `IZoomVideoSDKVirtualAudioMic` | `IZoomVideoSDKVideoSource` | `IZoomVideoSDKShareSource` |
| Send raw data | `IZoomVideoSDKAudioSender` | `IZoomVideoSDKVideoSender` | `IZoomVideoSDKShareSender` |
| Preprocess | none listed | `IZoomVideoSDKVideoSourcePreProcessor` | `IZoomVideoSDKSharePreprocessor` |

**If the task is audio-specific and missing from the table:** a virtual speaker is `IZoomVideoSDKVirtualAudioSpeaker`, and audio device testing uses `IZoomVideoSDKTestAudioDeviceHelper`, which is one of the four settings helpers.

**If the task concerns the audio of a share:** the senders group includes `IZoomVideoSDKShareAudioSender`, the share audio sender, and `IZoomVideoSDKShareAudioSource`, the share audio source.

**If the task involves the camera:** `IZoomVideoSDKVideoHelper` is the class for both video and camera controls.

**If the task is another session feature:** a separate helper covers it.

- Chat messaging uses `IZoomVideoSDKChatHelper`.
- Cloud recording uses `IZoomVideoSDKRecordingHelper`.
- Phone dial-out uses `IZoomVideoSDKPhoneHelper`.
- The command channel is `IZoomVideoSDKCmdChannel`.
- The whiteboard uses `IZoomVideoSDKWhiteboardHelper`.
- Annotations use `IZoomVideoSDKAnnotationHelper`.

The two preprocessing class names differ in capitalization, with `PreProcessor` for video and `Preprocessor` for share, so they need to be typed exactly as shown.